A freelance developer named Hana has Claude working through a backlog for a client's booking site. The test suite needs a few configuration values and a credential for a staging service, and she keeps retyping them into each task she sends.

Hana's tasks run in a Claude project, a single ongoing conversation where Claude starts a thread for each piece of work. The feature is in public beta on Pro, Max, Ultra, Team, and Enterprise plans. A thread is a Claude Code cloud session unless she lets Claude run it on her computer, and cloud threads get environment variables and network secrets from their cloud environment. She configures that environment with the variables and secrets the work needs. The project's environment is chosen in **Project settings > Environment**, and choosing a different one there applies to new threads.